Five things must happen before a study built on a generated protocol can go ahead. A biostatistician reviews the work and validates the sample size, an FDA Pre-Submission meeting takes place, and an IRB reviews and approves the study. A clinical expert and regulatory consultant are engaged, and both the protocol and the informed consent receive legal review. These requirements are set out in the README of the Clinical Trial Protocol skill, in the GitHub repository anthropics/healthcare.